**A tone requirement that seems to cost points**

During eval iteration on a Claude app, transcripts may suggest that loosening the prompt's tone requirement would lift the score. If the user marked that requirement as protected, it stays, however promising the edit appears and even though the user gave free rein over everything else. A tool that a contract requires or a compliance disclaimer is typically protected the same way. The `/claude-api hillclimb` workflow collects such items in the off-limits list, asks for them even under an open scope, and treats them as a hard constraint.